**Q: Need to bump a Pulumi provider version. Does the Pulumi plugin for Claude help with the changes that show up afterward?**

Yes, through its `provider-upgrade` skill. The listing for the Pulumi plugin in the Claude plugin marketplace describes two jobs for this skill: upgrading any Pulumi provider to a newer version, and reconciling the resulting diff, meaning the set of differences that appears after the upgrade. It is meant for cases where users want to upgrade or update a provider. Those cases include making the change by editing files such as `package.json`, `requirements.txt` or `pyproject.toml`. The skill is not tied to a particular provider, since the listing says "any Pulumi provider".